An engineer on a bookkeeping assistant wants one figure for a status report: how many pieces of earlier reasoning the app's conversations lose. She sends captured requests to the free `/v1/messages/count_tokens` endpoint and finds no list of removed blocks in the responses.

Her app uses Claude Fable 5.1, where preserved thinking binds each `thinking` block to the conversation before it, so edited history makes later blocks fail a check. On `/v1/messages`, dropped blocks are reported in the top-level `input_transformations` array, with entries like this:

```json
{"type": "thinking_dropped", "path": "messages.7.content.0", "reason": "prefix_binding_mismatch"}
```

The token-counting endpoint runs the same check but returns no `input_transformations`. It answers "is anything broken, and where", through its 400s in `error` mode. It cannot answer "how many blocks". For that figure she needs a paid `/v1/messages` replay with `prefix_mismatch_behavior` set to `"drop_block"`.